`/claude-api build-eval` works down an ordered list when it looks for realistic inputs to evaluate a Claude app. Production transcripts or logs come first. Bug reports, support tickets and "this went wrong" examples are second, examples hand-written by the user are third, and inputs synthesized from the codebase are fourth. The workflow picks the first source that is both available and one the app's owner is comfortable using, and it asks about these sources whether or not an eval set already exists.